**Q: Am I right that a fine-tuned Claude 3 Haiku is supposed to do better than a general-purpose model on narrow business tasks?**

Yes, that is Anthropic's claim. In its July 10, 2024 announcement of fine-tuning in Amazon Bedrock, Anthropic said that fine-tuning encodes company and domain knowledge into Claude 3 Haiku, which allows it to excel, compared to more general models, in the areas crucial to a business. The examples of domain-specific actions it named were classification, interactions with custom APIs, and interpretation of industry-specific data. The claim concerns specialized tasks of that kind, where knowledge of the company or field matters.